**Building a "pages read" panel**

An online tutoring product wants a sidebar listing each page Claude opened, with its title and retrieval time. The developer planned to extract URLs from Claude's prose.

The Claude API response already records each web fetch as structured blocks. A `server_tool_use` block named `web_fetch` carries `input.url`. A `web_fetch_tool_result` follows, and its `tool_use_id` equals the call's `id`.

```json
[
  {
    "type": "server_tool_use",
    "id": "srvtoolu_01234567890abcdef",
    "name": "web_fetch",
    "input": { "url": "https://example.com/article" }
  },
  {
    "type": "web_fetch_tool_result",
    "tool_use_id": "srvtoolu_01234567890abcdef",
    "content": {
      "type": "web_fetch_result",
      "url": "https://example.com/article",
      "content": {
        "type": "document",
        "source": {
          "type": "text",
          "media_type": "text/plain",
          "data": "Full text content of the article..."
        },
        "title": "Article Title",
        "citations": { "enabled": true }
      },
      "retrieved_at": "2025-08-25T10:30:00Z"
    }
  }
]
```

Starting from the result block, the sidebar reads `content.url`, `content.retrieved_at` and `content.content.title`. The page text itself sits in the `document` block's `source`.